After being turned down for Enterprise Frontier Safeguards (beta), or after an approval ends, first look for a reapplication time on the application's page in Anthropic's Verification Portal. The page reads **Not eligible yet** in both situations. With no time shown, reach Anthropic through **Contact support**. With a time shown, hold off until it arrives, and only then use **Apply again** to submit a new application.